**`permissions.blockWritesOutsideWorkingDirectories` and settings files in Claude Code**

`permissions.blockWritesOutsideWorkingDirectories` is a Claude Code setting that stops Claude from writing outside the session's working directories. While it is on, it also covers any file that Claude Code treats as one of its settings files. A write to such a file fails with this tool error:

```text
<path>: Writes to Claude Code settings files are blocked while permissions.blockWritesOutsideWorkingDirectories is on, because a settings file can lift that block. While a managed settings folder cannot be resolved, any .json file counts as one.
```

The reason is in the message: an edited settings file could switch the restriction off.